An organization may want Claude Code in WSL to take its managed settings, the settings that the organization deploys, from the Windows policy chain. The key that makes WSL read them from there is `wslInheritsWindowsSettings`. It is managed-only, so an administrator sets it in the deployed settings, and a developer cannot turn it on from a user, project or local settings file.